**Optibot Code Review: authentication and CI/CD**

*Q: We'd love to have Optibot check code automatically in GitHub Actions, where nobody is around to click through a login. My guess is that there's an API key option for that. Am I right?*

Yes. The Optibot Code Review plugin for Claude Code includes authentication management and CI/CD integration, where CI/CD means the automated pipeline that builds and deploys code. There are two ways to authenticate. A person can log in interactively with OAuth, or API keys can be used in headless environments, meaning ones with no interactive user, such as GitHub Actions. The API key route fits your case, and it lets you add automated code review to your deployment pipeline.